**Choosing a key region from Singapore**

Servers, databases and deployment scripts for a ferry-booking assistant all sit in a Singapore cloud region. The developer assumes that placing the encryption key next to those servers will also be the fastest choice for data stored on Claude Platform.

With customer-managed encryption keys (CMEK), the caller is Anthropic, which asks the key management service (KMS) to wrap or unwrap data keys when it writes or reads stored data. On Claude Platform and Claude Enterprise, Anthropic processes all encryption operations in US regions.

A key outside the US is allowed, at some cost in latency. The developer can keep the key near the rest of the infrastructure and accept that cost, or choose one of the lowest-latency regions named on the CMEK setup page for that KMS.